**Briefing: marketing in Claude for Small Business**

**What exists.** Anthropic's Claude for Small Business plugin covers marketing with two workflows. Filling the posting calendar is the job of `/social-content-engine`. The numbers and the reviews belong to `/marketing-monday`, which runs on a weekly schedule. An owner can also ask in plain words: "plan next week's content".

**What they produce.** Claude drafts the coming week's posts in the owner's voice, adds on-brand graphics, and cuts them into every format the business's channels require. It puts the previous week's sales by channel on a single page beside marketing results, and it writes replies to the week's new reviews.

**Who approves.** Posts are staged for the owner's approval, and review replies wait for an OK.

**Connected apps.** Sixteen connectors (links between Claude and an outside tool) are supported: Apollo, Canva, Clay, Gmail, HubSpot, Intuit Mailchimp, monday.com, Notion, PayPal, Shopify, Square, Stripe, TikTok, Trello, Zoho CRM, and Zoho Desk. Claude can also draft the calendar, captions, and design briefs, and build the weekly page out of exported sales and pasted reviews.

**What partners claim.** Two of those connectors feature in partner statements in Anthropic's announcement. The Shopify statement says merchants can see live sales and inventory, have a reorder drafted before a bestseller sells out, and turn the product catalog into next week's campaign. The TikTok statement says that, with TikTok business tools integrated, an owner "can go from an idea to a live TikTok campaign in one conversation" and understand what that campaign returned.